Staff at Hamid's architecture firm miss the start of Zoom calls because they are heads-down in Team Chat. As the firm's in-house developer, he wants the chat bot to react the moment a meeting begins.

The Zoom plugin for Claude, in the anthropics/knowledge-work-plugins repository, shows this as an advanced multi-skill integration in its LLM-powered Team Chat bot use case. The bot subscribes to Zoom meeting events through webhooks, which are requests posted to its server, and notifies people in Team Chat. The handler has this outline:

```javascript
// Webhook handler for meeting events
app.post('/meeting-webhook', (req, res) => {
  const { event, payload } = req.body;
  
  if (event === 'meeting.started') {
    // Notify in Team Chat
  }
  
  res.status(200).send();
});
```

It pulls `event` and `payload` out of `req.body` and sends the chat notification only when `event === 'meeting.started'`. The closing `res.status(200).send()` sits outside the `if` block, so the handler ends with it for other events too.